**A contractor asked for a copy of our org's Terraform state to debug a module. What would they learn?**

*It covers only Anthropic organization resources: workspaces, service accounts, federation. No agents.*

They would get no secrets, because state for the organization resources of the Anthropic Terraform provider (beta) holds none. They would, however, see which people and which service accounts can act in your organization. The file records, in plain text, the layout of your workspaces and service accounts along with your federation issuers and rules. If the configuration uses the `anthropic_organization_user` or `anthropic_organization_users` data source, it also lists members' names, emails and roles. Check whether either data source appears in the configuration, and treat the state as a description of who has access when you decide whether to send it.